Eighteen is the minimum age for using Anthropic's services, which means a 17-year-old is not eligible to use Claude. Age is one of two conditions. An adult also has to be in a place where access is offered, and Anthropic calls these places supported locations. A person who is 18 or older and in a supported location satisfies both requirements for Claude.